**Enabled code execution by beta header only. Body untouched. Can that really disturb earlier thinking?**

Yes, it can. Request headers are normally outside the prefix that the Claude API compares for preserved thinking, the check that the conversation before a replayed thinking block hasn't changed. The exception is a beta that makes the API inject a tool server-side. Code execution and the web-search fallback are examples. The injected tool changes the tool set that the check sees, even though the two request bodies are identical, so a body-only diff shows nothing.

When you investigate dropped thinking, record the beta headers of each request next to its body and ask whether any of them brings in a tool. Other header changes are not part of the compared prefix.